**How to teach a Managed Agents coordinator when and how to delegate**

Delegation tools are given automatically to a coordinator, the agent that hands work to subagents in a Claude Managed Agents (beta) multiagent session. The policy for using them comes from its `system` prompt. Build that prompt in four steps.

1. **Route the work.** Name what gets handed off, which agent receives it and how many run at once.
2. **Draw the boundaries.** Say what the coordinator keeps for itself and what is too small to delegate. Each delegation costs a round-trip and a fresh briefing, which a single-step task does not repay.
3. **Require complete briefs.** Subagents cannot see the coordinator's conversation, so every task has to include its paths, constraints and report format.
4. **Name the workflow trigger.** With the `multiagent_20261001` type, dynamic workflows are on by default. Keep them on and state which tasks start a workflow run. Suitable tasks include reviewing hundreds of documents, cross-checking many sources and applying one step to many items.

In Python, with `translator` created earlier as an agent named "Translator":

```python
lead = client.beta.agents.create(
    name="Localization lead",
    model="claude-opus-5-6",
    system="Send help articles to Translator, at most four at once. In every task, give the input path, output path, glossary rules and report format. Fix single strings yourself, and keep terminology decisions and the final summary for yourself. For hundreds of articles, start a workflow run.",
    multiagent={"type": "multiagent_20261001",
                "subagents": {"type": "enabled", "predefined_agents": [translator.id]},
                "workflows": {"type": "enabled", "predefined_agents": [translator.id]}},
)
```

Set `workflows` to `{"type": "disabled"}` when the user has ruled workflows out or asked to keep the agent's cost down. With workflows on, give the session a budget; its amount is in cents, so "500" is $5.